**Two services share one workspace API key today. Do both need the same scope once we federate them?** *One summarizes tickets with Claude, and the other also maintains our Skills.*

No, pick per workload. In Workload Identity Federation, a rule with `oauth_scope` set to `workspace:developer` gives the same access as a workspace API key in the same workspace, so it is the like-for-like replacement. Use it for the service that maintains Skills.

The summarizer only calls Claude and never manages Files, Skills, or other resources, which is the case `workspace:inference` is meant for.

During the move, unset `ANTHROPIC_API_KEY` and `ANTHROPIC_AUTH_TOKEN` rather than blanking them. Those variables override federation entirely in the Claude SDK's credential order.